**Q: Is there anything in the Claude marketplace for NotePlan? I use it on my Mac every day.**

Yes. The Claude marketplace has a plugin called Noteplan, listed at claude.com/marketplace/plugins/noteplan. Its listing describes it as an "MCP server for interacting with the NotePlan app on macOS", and the page offers an "Add to Claude" link. The description names macOS specifically, so it matches a Mac setup like yours. In terms of scope, the listing says the server covers notes and tasks, calendar events and reminders, search, organization by folders, spaces and tags, and control of NotePlan's plugins, themes and templates. It also states that all operations run locally on your device.